**Does Claude train on our sales data? I've heard it's off by default on the business plans.**

You heard correctly for two named plans. Anthropic's Claude for sales page states that Claude does not train on your data by default on Team and Enterprise plans. Both qualifiers belong to the claim: it describes the default, and it covers Team and Enterprise. The same page says that Claude comes with enterprise security and full audit trails, which Anthropic presents as the security and controls that revenue leaders expect.